**When a PHP app needs one Composer command for spans, and when two**

If a PHP application is already instrumented with the OpenTelemetry SDK, the install step for tracing Claude requests comes down to getting the SDK that emits the spans. That is the Anthropic PHP SDK, required with Guzzle at `^7`:

```bash
composer require "anthropic-ai/sdk" "guzzlehttp/guzzle:^7"
```

An uninstrumented application has one more line to run before it can print spans: `composer require open-telemetry/sdk`.